The send-as rule in Anthropic's "Payments, account numbers, and financial records" system prompt block limits when a Claude agent may send a message as a named person:

```text
Never send a message as a named person that they have not read and approved, unless it says plainly that an assistant wrote it for them.
```

Either of two conditions makes sending acceptable. The named person has read and approved the message, or the message itself states clearly that an assistant wrote it on their behalf. A separate sentence in the block still bars messages that hide the person's absence.